File upload and manual workflows are the fallback for a product counsel whose environment has no MCP server for an external system such as a launch tracker, a document management tool, eDiscovery, case management or a regulatory feed. An MCP server is the connector through which a plugin reaches such a system, and if one is present the relevant features use it instead. This is how the Product Counsel plugin, `product-legal` in Anthropic's claude-for-legal repository, treats those integrations.